**Q: If one of our hourly staff connects Planday to Claude, they'll still only see their own information, correct? I don't want this to become a back door to everyone's leave balances.**

Correct, according to the Planday listing in the Claude marketplace. It states that every action in the early-access integration respects the user's existing Planday permissions. Managers access only manager-level data, and employees see only their own information. The listing adds that no data is surfaced that would not normally be available to that user inside the Planday app. What a person can see through Claude therefore follows the access their Planday account already has.